A protocol produced by Anthropic's clinical-trial-protocol-skill (anthropics/healthcare repository) is saved in pieces and then joined. Step 2 writes sections 1-6 to `02_protocol_foundation.md`, Step 3 writes sections 7-8 to `03_protocol_intervention.md`, and Step 4 writes sections 9-12 to `04_protocol_operations.md`. The joining also happens in Step 4, and the complete text ends up in the waypoint file `02_protocol_draft.md`, despite the `02` at the start of its name.